**Several workers serve one conversation and each assembles the tool list itself. Could that cause `tools_changed`?**

Yes, even when all workers hold the same set of tools. Cache diagnostics on the Claude API returns `cache_miss_reason.type` of `tools_changed` whenever the `tools` array differs from the previous request. Additions and removals count, but so does a different order, and so does `input_schema` JSON that was serialized non-deterministically. Two workers that load tools in different sequences, or write schema keys differently, send different requests as far as the prompt cache is concerned.

Have every worker send the same list on every turn, in one fixed order, and serialize the schemas deterministically, for example by sorting the keys.